# Current and legacy audit tools in the TestDino MCP server

The TestDino MCP server, which gives AI coding agents access to TestDino test data, can expose either of two tool sets for auditing Playwright test code. The current set is a split pair, `get_audit_report` and `submit_audit_report`. The legacy set is a single tool, `test_audit`, steered by an `action` parameter. The TestDino plugin's `testdino-audit` skill maps each operation onto both sets.

| Operation | Current tools | Legacy tool |
|---|---|---|
| Fetch the audit context (read-only) | `get_audit_report` with `action: "context"` | `test_audit` with `action: "analyze"` and no `score` |
| Submit the completed report | `submit_audit_report` | `test_audit` with `action: "analyze"` plus `score` and `markdownReport` |
| Browse or retrieve earlier audits | `get_audit_report` with `action: "list"` or `action: "get"` | `test_audit` with `action: "list"` or `action: "get"` |

The legacy tool uses `action: "analyze"` twice. With `score` omitted, the call fetches context. With `score` and `markdownReport` included, it submits the finished audit, which consists of a score and a markdown report. The current pair gives submission its own tool and assigns context, listing and retrieval to `get_audit_report`. The `list` and `get` actions carry the same names in both sets.

One ordering rule applies to either set: the skill tells Claude not to write findings, a score or headings until the context call has returned. On choosing between the sets, Claude is to favor the split pair whenever it is available, fall back to `test_audit` only when no other audit tool is exposed, and never make up a tool absent from the available tool list.